An astronomy club's observation planner needs Claude Mythos Preview to reason within a set token allowance before suggesting targets. A volunteer offers spare cloud credits on AWS, Google Cloud or Microsoft Foundry and asks which one to use.

For this combination, only the Claude API qualifies. Extended thinking, the legacy setting with `budget_tokens`, is listed for Claude Mythos Preview on the Claude API alone, with the status available. No other platform lists that model for the feature.

A Messages API call in Python looks like this:

```python
client = anthropic.Anthropic()

response = client.messages.create(
    model="claude-mythos-preview",
    max_tokens=16000,
    thinking={"type": "enabled", "budget_tokens": 10000},
    messages=[{"role": "user", "content": "Order these five targets for tonight."}],
)
```

The budget is a target rather than a cap, and only `max_tokens` is a hard limit. Extended thinking is deprecated, with adaptive thinking recommended on any model that accepts both.